**`key` and `hold_key` compared: two keyboard actions in the Claude Messages API's `computer` toolset**

The `computer` toolset of the Claude Messages API includes an action that presses keys and another that keeps them held down. Both name their keys in a `text` string. They differ in the second input field, which counts repetitions in one case and seconds in the other.

| | `key` | `hold_key` |
|---|---|---|
| Block type | `ComputerKeyToolUseBlock` | `ComputerHoldKeyToolUseBlock` |
| Input type | `ComputerKeyInput` | `ComputerHoldKeyInput` |
| Effect | presses a key or key combination | holds a key or key combination for a specified duration |
| `text` | the key or combination to press | the key or combination to hold |
| Second field | `repeat`, optional number or null | `duration`, number of seconds |
| Limits | 1 to 100, default 1 | maximum 300 |

The two actions share one syntax. In `key`, a "+" joins modifiers to a key, as in "ctrl+s", "alt+Tab" and "ctrl+shift+Escape". The `hold_key` action uses the same key syntax as `key`.

A `ComputerKeyInput` that presses a combination three times:

```json
{"text": "alt+Tab", "repeat": 3}
```

A `ComputerHoldKeyInput` that holds the same combination for two seconds:

```json
{"text": "alt+Tab", "duration": 2}
```

Because `repeat` is optional and defaults to 1, `{"text": "ctrl+s"}` is a complete `key` input that produces a single press. In `ComputerHoldKeyInput`, neither `text` nor `duration` is marked optional, and a hold can last at most 300 seconds.